# Troubleshooting member reports in Claude for Government

**"My message fails with 'Request too large'."**
The chat or token-count request is over the size limit for a single request. Release 2026.10.14.1 turned this failure into a 413 `request_too_large` error. Follow the message: start a new conversation, or send fewer or smaller attachments.

**"After a relaunch, Cowork is gone."**
Chat or Advanced file analysis can disappear the same way. Compare the **Claude Desktop home** choice on the Config pages with settings enforced at a higher level. Release 2026.10.21.1 introduced a breaking change for such conflicts, under which members on Claude Desktop 1.52386.0 or later may lose one of these features after a required relaunch.

**"I was signed out, and my role and seat tier are different."**
Check whether directory sync (SCIM) moved the member. Release 2026.10.21.2 let existing members move to their provisioning rule's organization with no prior sign-in, and that move signs them out and resets role and seat tier.

**"Auto mode keeps asking before terminal commands."**
Look at **Blocked shell commands**. Under a change in release 2026.10.21.1, any command listed there makes Claude Desktop's Code tab ask before every command Claude runs in its Terminal panel, in Auto mode and bypass-permissions mode alike.

**"Our network blocks `api.anthropic.com`. What about update checks?"**
Release 2026.10.22.1 added a setting for these networks: **Check for updates on releases.claude.com**, under Config > Compliance and telemetry. An admin has to turn it on, since it is off by default, and it needs Claude Desktop 1.26832.0 or later.